A contact-cleanup agent on the Claude API merges duplicate customer rows in a sales database. Its developer scores each test by reading the closing message, which usually says the duplicates were merged, and never opens the database.

For an agent that acts on an environment, the eval should grade the end state, not the transcript. The developer runs each task in a disposable workspace, here a throwaway copy of the database, and then scores programmatically what the agent left behind. For this agent the checks are that the expected rows and values are present, that nothing off-limits was touched, and that step and tool-call counts stayed within budget. For a coding agent the same approach checks that tests pass, that the diff applies cleanly and that expected files exist.